Creating a skill version, listing a skill's versions, downloading a version's content, getting one version and deleting one version are five separate calls on the Claude platform. They share a base path, in which `{skill_id}` stands for the skill concerned:

```
/v1/skills/{skill_id}/versions
```

The calls are named Create Skill Version, List Skill Versions, Download Skill Version Content, Get Skill Version and Delete Skill Version. Together they make up the Skill Versions API, which is in beta and is documented at platform.claude.com/docs/en/api/beta/skills/versions.